Every report of discarded reasoning from a bus fleet maintenance scheduler on `claude-opus-5-6` opens a bug ticket, and the engineers close many of them with nothing to change. They want a rule for which reports deserve work.

The reports are `input_transformations` entries, which the Claude API returns when the beta header `thinking-binding-controls-2026-08-01` is sent. The `reason` field sorts them:

- `prefix_binding_mismatch` is yours to fix, because the content before a thinking block differs from what the block recorded. It appears with type `thinking_dropped` or `thinking_mismatch_allowed`.
- `model_binding_mismatch` is not yours to fix. The current model can't read blocks from the model that produced the block.
- `organization_binding_mismatch` is not yours to fix either. Another account produced the block.

Tickets should therefore open only for `prefix_binding_mismatch`. Any entry with a `type` or `reason` that the code doesn't recognize should be ignored.